The Slop Test is a reference file, `reference/slop_test.md`, belonging to the outreach-composer skill in Anthropic's small-business plugin, which lives in the GitHub repository anthropics/knowledge-work-plugins. It instructs Claude to run every outreach draft through the test before showing that draft to the business owner. The file lists the specific patterns that make copy read as machine-written, and it says owners recognize all of them instantly because their own inboxes are full of them.